Freelance web developer Lucía pays for the Pro plan and wants to check a client's online shop for vulnerabilities, with the client's permission. Before setting aside an afternoon, she wants to know whether her account is enough.

It is, with one setting to change. The Claude Security plugin for Claude Code uses dynamic workflows to orchestrate the agents in a scan. For those workflows, the plugin requires one of the following: a paid plan, Anthropic API access, or a third-party provider such as Amazon Bedrock, Google Cloud's Agent Platform, or Microsoft Foundry.

On Pro, dynamic workflows have to be turned on. Lucía enters this at the Claude Code prompt:

```text
/config
```

She finds the Dynamic workflows row and switches it on there. With the plugin installed, she can then run `/claude-security` to start the scan.